**payroll-prep's data check before staging a Gusto run**

The payroll-prep skill in Anthropic's small-business plugin proves that Gusto is returning data before anything is staged, by pulling `list_employees` and `list_pay_schedules`. A green connection badge is not treated as proof that the data is there. If the company reports a headcount while either list comes back empty, or the payroll-blockers call errors instead of answering, the skill tells Claude to stop the staging path, say so in one line and offer the spreadsheet path.